**Q: I thought only the TypeScript Agent SDK let you choose which built-in tools the agent starts with. Can Python do it, including turning them all off?**

Python caught up in version 0.1.12, when the Python Claude Agent SDK added a `tools` option to `ClaudeAgentOptions`, matching the TypeScript SDK. It controls the base set of available tools, and that release accepted three forms: an array of tool names, an empty array that disables all built-in tools, and a preset object that selects the default Claude Code toolset.

```python
from claude_agent_sdk import ClaudeAgentOptions

# Only these tools
ClaudeAgentOptions(tools=["Read", "Edit", "Bash"])

# No built-in tools
ClaudeAgentOptions(tools=[])

# Default Claude Code toolset
ClaudeAgentOptions(tools={"type": "preset", "preset": "claude_code"})
```

To turn every built-in tool off, pass `[]`.